**Q: Our egress logs show an app talking to `claude.googleapis.com`. What is that, and shouldn't Claude traffic be going to an Anthropic IP?**

That host is Google Cloud's gateway for Claude Models on Google Cloud (Anthropic managed). API requests on that platform go to `claude.googleapis.com`, and the gateway forwards them to Anthropic. If the app uses that platform, the log entry is expected.

Anthropic's inbound IP addresses (`160.79.104.0/23`, `153.61.224.0/22` and `2607:6bc0::/48`) are what networks connect to for the Claude API, Claude Console and claude.ai. They don't apply to API requests on Claude Models on Google Cloud (Anthropic managed), so an outgoing rule for those ranges doesn't cover this app's calls to the gateway.